With default settings, the Claude API begins clearing old tool results only after a prompt grows past 100,000 input tokens. That behavior belongs to tool result clearing (`clear_tool_uses_20250919`), a strategy of the context editing beta (header `context-management-2025-06-27`). A developer who wants clearing to start at a different point can set another threshold, measured either as a token count (`input_tokens`) or as a number of tool uses (`tool_uses`). The option that holds this threshold is `trigger`. Starting at 50,000 tokens looks like this in a Python request's `edits` entry:

```python
{"type": "clear_tool_uses_20250919", "trigger": {"type": "input_tokens", "value": 50000}}
```